**An exception arrives mid-stream from a Managed Agents session: is it fatal?**

Partway through `async for event in stream`, a Claude Managed Agents session can deliver an error event, and the Python SDK surfaces it as an exception. The reference custom tool loop (beta, Python 3.11+, `anthropic` 2.19.0+) responds by reconnecting instead of exiting. Its rule is to re-raise only statuses from 400 through 499 that are not 408, 409 or 429, and an in-stream error doesn't carry such a code. What identifies this case is an `APIError` with status 200.